**What's the URL and auth for listing Managed Agents deployments on Google Cloud, the Anthropic managed option?**

On Google Cloud (Anthropic managed), the List Deployments call goes to `claude.googleapis.com`, with your project and workspace ID built into the path before `/invoke/v1/deployments`. Authentication is a bearer token printed by `gcloud`:

```bash
curl https://claude.googleapis.com/v1/projects/$ANTHROPIC_GOOGLE_CLOUD_PROJECT/locations/global/workspaces/$ANTHROPIC_GOOGLE_CLOUD_WORKSPACE_ID/invoke/v1/deployments \
    -H 'anthropic-version: 2026-10-21' \
    -H 'anthropic-beta: managed-agents-2026-04-01' \
    -H "Authorization: Bearer $(gcloud auth application-default print-access-token)"
```

Set `ANTHROPIC_GOOGLE_CLOUD_PROJECT` and `ANTHROPIC_GOOGLE_CLOUD_WORKSPACE_ID` before running it. The location segment is `global`. The request also sends `anthropic-version: 2026-10-21` and the Managed Agents beta header, `anthropic-beta: managed-agents-2026-04-01`.